**Plotting ideas we never ran**

*Experienced with eval dashboards, new to Claude API hillclimbs, where each round tries a change and scores it. I planned a graph for my custom results page with a projected trend line and points sorted from worst to best. Fine?*

No on both counts. On a hillclimb results page built in addition to `report.html`, a chart plots only what was tried in each round, and it keeps the rounds in order. A projection shows something nobody tried, and sorting by score breaks the round sequence. The chart is also optional: the variants table and the per-case table are what the page needs, so you can skip the graph entirely if it adds nothing.